**`office_agent.token.usage` span event**

`office_agent.token.usage` is a span event that Office agents emit on each `agent.stream` span (one API call to Claude), once per non-zero token type. Its attributes are `token_usage.type` (`input`, `output`, `cacheRead` or `cacheCreation`), `token_usage.model` and `token_usage.token_count`. The event mirrors the `*.token.usage` counter shape emitted by other Anthropic products, so a single collector can aggregate token cost across products by grouping on `service.name`. It reaches custom OpenTelemetry collectors, available to Claude Enterprise organizations and to Amazon Bedrock, Google Vertex AI and gateway deployments.